Step 7 of Task 2 (Financial Modeling) in the initiating-coverage skill tells Claude to build a DCF Inputs tab, where DCF stands for discounted cash flow. The tab prepares inputs for the valuation carried out in Task 3. Its template covers only the projection years, 2025E through 2029E, with E marking estimates. The skill is part of the equity-research plugin in Anthropic's anthropics/financial-services GitHub repository, and DCF Inputs is one of the six essential tabs of the Excel model.